**Could somebody paste a short Python script that dumps our organization's batch rate limits? I keep guessing at attribute names.**

This uses the Rate Limits API through the Anthropic Python SDK. It needs Admin API credentials, and the default client reads an Admin API key from `ANTHROPIC_API_KEY`.

```python
import anthropic

rate_limits = anthropic.Anthropic().organization.rate_limits.list(group_type="batch")

for entry in rate_limits:
    models = f" ({', '.join(entry.models)})" if entry.models else ""
    print(f"{entry.group.type}{models}")
    for limit in entry.limits:
        print(f"  {limit.type}: {limit.value}")
```

Passing `group_type="batch"` restricts the response to the batch category. The outer loop fetches further pages automatically. Each entry exposes `group.type`, `models`, and `limits`, and each limit has a `type` and a `value`. Keep the `if entry.models` guard so the join runs only when the entry has a model list.